Autocomplete showed a handy public class deep inside the Anthropic C# SDK, so a developer writing a podcast show-notes generator used it to log her requests to the Claude API. The class appeared nowhere in the documentation. After a minor update of the `Anthropic` NuGet package, her project stopped compiling.

The SDK's versioning policy permits this. The package generally follows SemVer, which reserves breaking changes for major versions, but it makes an exception for library internals that are technically public and not intended or documented for external use. Those may change incompatibly in a minor version, so `public` visibility alone doesn't mean that a type is stable.

Her fix is to depend on documented features. The SDK has no logging option, and the documented way to log requests is to write a middleware with `Handler.Create()` and set it in `Handlers` when creating the client.